**Keeping tool-blocking hooks in force on self-hosted runners**

Hooks that block tool calls don't take effect from a repository when the Claude Code self-hosted runner is configured to ignore repository hooks. Ahead of an update to v2.1.345 or later, such fleets should define the hooks in managed settings instead: the file inside the runner image, plus server-managed settings where those exist. The runner option that triggers this requirement is `--trust-workspace false`. It concerns self-hosted environments, available in public beta to Team and Enterprise plans.